**Mimecast GCI and Claude Enterprise**

Mimecast's Governance, Compliance & Insights (GCI) platform integrates with the Claude Compliance API, the Anthropic API through which security and compliance platforms receive Claude activity. The integration brings Claude Enterprise conversations into the unified governance and compliance experience that organizations already use for email and collaboration data. No new interfaces or workflows are required. To connect it, the organization's Primary Owner enables the Compliance API, an access key is created, and the team follows the Mimecast setup guide.